**Our support queue is swamped. Can the persona research I did in Claude help cut ticket volume, or is it only useful for marketing?**

It can help with support. As a follow-up to the persona analysis, ask Claude to pull the most common support ticket themes for your largest customer segment and to show which product changes would eliminate the top three issues. That request surfaces quick wins: changes that would reduce support volume and improve the experience for your biggest customer group. The persona work then gives your team something it can act on right away.